**`ant auth login --scope org:admin`**

This command is one of two ways to obtain the OAuth access token that the Claude API's beta Service Accounts endpoints require:

```
ant auth login --scope org:admin
```

The resulting token carries the `org:admin` scope, which every endpoint under `/v1/organizations/service_accounts` needs. The other way is a workload identity federation (WIF) rule. An Admin API key is no substitute for either, since those endpoints do not accept one. The Claude documentation points to "Manage WIF with the Admin API" for more on the subject.